# Decision Guide: Remote Connector or Desktop Extension for Claude?

Claude connects to tools either with a remote connector, which works through the web, or with a desktop extension, which works through the Claude Desktop app. These questions sort most tools into one group or the other.

**Is the tool a cloud service that you sign into?** Choose a remote connector. Slack, Notion, Linear and GitHub belong here, and so does your company's SaaS product.

**Does the tool appear in the Connectors Directory?** Anything you connect from the Connectors Directory is a remote connector, and it is available on all Claude surfaces: web, mobile, Cowork, Claude Desktop and Claude Code.

**Did you build the tool yourself and give it a public URL?** Use a remote connector and add it as a custom connector. It then has the same reach as other remote connectors, which is all surfaces.

**Does the tool run on your own computer?** Choose a desktop extension. Local files and folders, a database on localhost and desktop applications all fall in this group. Expect to use the tool only in Claude Desktop and Claude Code.

**Does it need access at the operating system level?** A tool that has to touch the filesystem, the clipboard or local processes calls for a desktop extension rather than a remote connector.

**Is there no cloud version at all?** A tool with no cloud version to connect to is also a case for a desktop extension.